Showing Claude-generated HTML in the browser involves two pieces in the Claude Agent SDK's TypeScript AskUserQuestion HTML previews demo. DOMPurify sanitizes the markup, and React's `dangerouslySetInnerHTML` puts it on the page. The markup comes from `opt.preview`, the preview field of an `AskUserQuestion` answer option, and the component responsible for the rendering is `QuestionView`, defined in `client/App.tsx`.